**Pairing code from `@Claude connect`**

The pairing code is what Claude returns in Slack when a Slack workspace admin sends `@Claude connect`; Claude's messages also call it a link code. It should be passed to whoever runs Claude Tag setup in the console. The code expires after 15 minutes, so the handoff needs to happen within that window, and an expired code is replaced by sending `@Claude connect` again.